An effort sweep, which tries the `effort` levels against an application's own evals, should be repeated after migrating from Claude Opus 5.5 to Claude Fable 5.2. The defaults differ: `medium` on Claude Opus 5.5 and `high` on Claude Fable 5.2, so a request without `effort` runs one level higher. Set the parameter explicitly first. The migration also calls for new cost and latency baselines and a review of the system prompts, skills and other instructions being carried over.